The reconnect filter for a Claude Managed Agents session with async tools (beta) removes calls that no longer need an answer from the client's list of candidates. Drop each call that has a result on the thread that made it. Drop each built-in or MCP call that has a confirmation on that same thread. Also drop each call that a `terminated` thread made, because such a thread accepts no further input.